RNA velocity, as explained in the veloVI reference of the scvi-tools skill in Anthropic's bio-research plugin, estimates the future state of cells. It does so by modeling two forms of RNA. Unspliced RNA is newly transcribed and still contains introns, while spliced RNA is mature mRNA from which the introns have been removed. The ratio of unspliced to spliced RNA indicates whether a gene is being upregulated or downregulated.